**Counting API keys and private keys in Claude Code sessions**

Learning how keys could be hidden from Claude without breaking people's work was the reason for a metric introduced in Claude Code 2.1.359 (January 5, 2027). Usage metrics began to carry a tally, per kind, of the API keys and private keys found in two places: prompts, and the content Claude reads. Only numbers were included, never the key values. Anyone who wants out of it can set `DISABLE_TELEMETRY=1`.